**Can federation rules be managed as code?**

*Platform engineer here. I want our Anthropic federation rules scripted instead of clicked together. What operations exist, and is there a catch?*

The Claude Admin API exposes workload identity federation rules at `/v1/organizations/federation_rules`. The Python SDK accessor `client.beta.organization.federation.rules` has `create`, `list` and `archive`, and the `ant` CLI mirrors them as `ant beta:organization:federation:rules create|list|archive`.

There are two catches. These endpoints are OAuth-only, so they take an `org:admin` bearer token and reject API keys. Also, if the script runs in CI, it gets that access through a rule with `oauth_scope: org:admin` targeting a service account whose `organization_role` is `admin`, and that one rule must be created by a human in the Claude Console.